**5-series model support for structured outputs**

Structured outputs, the stable Claude feature for JSON replies that follow a schema, is supported by thirteen 5-series models:

- Fable: `claude-fable-5-2`, `claude-fable-5-1`, `claude-fable-5`
- Mythos: `claude-mythos-5-2`, `claude-mythos-5-1`, `claude-mythos-5`
- Opus: `claude-opus-5-6`, `claude-opus-5-5`, `claude-opus-5`
- Sonnet: `claude-sonnet-5-6`, `claude-sonnet-5-5`, `claude-sonnet-5`
- Haiku: `claude-haiku-5-5`

One more model outside that numbering, `claude-mythos-preview`, supports the feature as well.